**Step 3 of the math-olympiad skill: "Clean the solution"**

"Clean the solution" is step 3 of the workflow in the math-olympiad skill, part of the math-olympiad plugin in the GitHub repository anthropics/claude-plugins-official. The skill labels the step "context isolation — the #1 lever". Its reasoning is that a solver agent's thinking trace biases a verifier agent toward agreement. According to the skill, a long chain of reasoning reads as supporting evidence even when the conclusion it reaches is wrong, so the trace is removed before a proof is checked.